Teams whose agents use GitHub repos, CLIs, or MCPs need a way to supply tokens without operating a secret store, sending the tokens along with every call, or losing sight of which end user the agent acted for. Anthropic's answer places those tokens in a separate store, applies envelope encryption before they are saved, and demands a signed request token to verify any retrieval. A proxy does the fetching and decrypts a credential only when it is needed. This built-in credential handling in Claude Managed Agents is called Vaults.